`combined_df` is the variable that holds the loaded data in the Claude Cookbook tutorial "How to build a RAG system using Claude and MongoDB" (March 6, 2024). It is a single pandas DataFrame that groups a subset of the tech-news-embeddings dataset, not the whole dataset. The data arrives from Hugging Face as Parquet files, and each of those files represents approximately 45,000 data points.